A client paging through a service account's workspace memberships in the Claude API knows it has reached the end when the response's cursor is null. While more results remain, the cursor is an opaque string pointing to the next page. That cursor is the `next_page` field. The memberships themselves arrive in `data`, an array whose items are `ServiceAccountWorkspaceMember` objects. These two fields make up the response of List Workspaces For Service Account, `GET /v1/organizations/service_accounts/{service_account_id}/workspaces`.